A solve rate of 92.3% at $1.19 USD per solved task appears in Anthropic's comparison of Claude models on coding work. The count covers 478 problems from Anthropic's own SWE-bench Pro subset, not the public leaderboard. It rests on a single run, with effort (the setting that trades cost for intelligence) left at the model's default. The model behind that figure is Claude Fable 5.1.